**My tokens keep group membership inside a nested object, not a top-level `groups` claim. Can self-hosted Claude Managed Agents read that?**

Yes. In an entry of `auth.issuers`, the list of OpenID Connect issuers that the self-hosted server accepts, `groups_claim` names the claim listing the caller's groups, and it defaults to `groups`. A value beginning with `/` is treated as a JSON Pointer into nested claims.

`subject_claim` follows the same rule. It names the claim that identifies the caller, defaults to `sub`, and also accepts a JSON Pointer. For a token whose groups sit under a placeholder `access` object, the issuer entry would include:

```yaml
subject_claim: sub
groups_claim: /access/groups
```

Leave either field out when your provider uses the default claim name.